**Q: Our admin swears no model is on a deny list, yet Claude Code won't let me switch to Default. The error says `your organization allows only the models listed in "availableModels"`. I thought only deny lists could block a model?**

An allowlist can block it too. That wording of "Can't switch to the default model" means your managed settings contain an `availableModels` allowlist, `availableModelsMatch` is set to `"exact"`, and the model that the Default option resolves to isn't on the list. Claude Code refuses the switch and leaves the session on its current model. You have two ways forward: run `/model` and pick one of the allowed models by name, or ask your administrator to update the managed `availableModels` setting that the message names.